# Exercise with Solution: Repair a Claude API Web Search Definition

**Task.** A developer plans to add company descriptions from the web to thousands of spreadsheet rows, using web search, a server tool that the Claude API runs. The chosen model does not support programmatic tool calling. Find two defects in this definition.

```json
{
  "type": "web_search_20260209",
  "name": "web_search",
  "allowed_domains": ["ex*.com"]
}
```

**Defect one.** The wildcard sits inside the domain. In `allowed_domains` and `blocked_domains`, `*` is permitted only in the path, as in `example.com/*` or `example.com/*/articles`. The API refuses an invalid format at request time with a 400 `invalid_request_error`.

**Defect two.** The `allowed_callers` field is absent. Models lacking programmatic tool calling require `["direct"]` with the `_20260209` web tool versions, and without it a validation error says to set it.

```json
{
  "type": "web_search_20260209",
  "name": "web_search",
  "allowed_callers": ["direct"],
  "allowed_domains": ["example.com/*"]
}
```

**Follow-up: what else changes?** The tool now takes direct calls from Claude only and skips internal code execution, so dynamic filtering of results is off. This is also how a `_20260209` or later version is used with Zero Data Retention (ZDR). The basic versions, `web_search_20250305` and `web_fetch_20250910`, are the other ZDR-eligible choice. For web fetch, eligibility does not stop a fetched site's publisher from possibly retaining parameters passed to the URL.

**Follow-up: can this run as a batch?** Yes, all server tools work in batch requests. Enriching a dataset with web information is a typical batch workload, as are verifying large document sets against current sources and running analysis code across many files.